**Revocable access in Claude's Microsoft 365 connector**

Revocable access means that the link between Claude and Microsoft 365 can be undone at two levels. A member disconnects their own integration in Customize > Connectors. On Team and Enterprise plans, an Owner can go further and remove the Microsoft 365 connector for the entire organization in Organization settings > Connectors.